**Q: What does the Certified queries setting in Claude Data do? And it's asking me for a plugin. If I clear that later, do we lose our certifications for good?**

Certified queries, a Claude Data beta feature on Team and Enterprise plans, controls whether users can certify queries so that Claude reuses them across your organization. When you turn it on, you pick the marketplace and plugin where the certified queries are stored, which explains the prompt.

Clearing that selection does make existing certifications go away, but the loss is reversible: select the same plugin again and they return. The setting sits under Data in Templates, in Organization settings > Artifacts. It is on by default on Team plans and off by default on Enterprise plans.